A platform engineer has to serve models from more than one provider to many product teams, and she wants to see how a larger company arranged this.

Anthropic's Atlassian case study outlines one design. Claude runs on the internal AI platform that Atlassian built to serve models across its products. At the center is an AI model gateway built on Gemini Enterprise Agent Platform (formerly Vertex AI), which is the primary routing path and manages and interconnects AI workloads across providers. Atlassian scales this on Google Kubernetes Engine alongside Google Cloud's GPUs and TPUs. Sherif Mansour, Atlassian's Head of AI, gave the reason: "In the world of AI, you cannot use one tool for everything." He said working with Google Cloud and Anthropic lets Atlassian automatically route the right workload to the right model.